Each time a new model release comes out, a school district's systems administrator adds it to a block list by hand. He wants the opposite arrangement: only the versions he wrote down are allowed.

Claude Code's `availableModelsMatch` managed setting gives him that. Set to `"exact"`, it makes each model ID in the `availableModels` allowlist permit only the version it names:

```json
{
  "availableModels": ["claude-opus-5"],
  "availableModelsMatch": "exact"
}
```

Under the default prefix matching, `claude-opus-5` would also permit later releases that extend it, such as Opus 5.5. With `"exact"`, it doesn't. An `"exact"` list affects the Default option only when the managed `availableModels` list names at least one model or family. The key works only in managed settings and requires Claude Code v2.1.283 or later. Earlier versions ignore it, so he also sets `requiredMinimumVersion`.